If one slow tool call or one unanswered approval should not bring a whole session to a stop, Claude Managed Agents has a feature for that. The agent goes on working, responds to messages during running calls, and only the call that needs approval waits. This behavior comes from async tools. Enabling them is the usual recommendation, with two caveats: spending can rise, and there are cases where an agent is better configured without them. A developer who does not want the behavior can turn it off.